# How to sign in so that `/schedule` works in the Claude Code CLI

Cloud scheduled tasks (research preview; Pro, Max, Ultra, Team, and Enterprise plans) are created from the Claude Code CLI with `/schedule`. The feature was formerly named routines, which is why `/routines` exists as an alias for `/schedule` and why the web page is `claude.ai/code/routines`. Some Desktop app versions used with a third-party provider also still show a **Routines** sidebar entry and a **New routine** button.

`/schedule` needs a claude.ai subscription login. It is unavailable under a Console API key, an Anthropic profile or federation credential, or a cloud provider such as Amazon Bedrock, Google Cloud's Agent Platform, or Microsoft Foundry. In those cases you see `Unknown command: /schedule` or a message giving the reason.

1. **Clear the shell variables.** `ANTHROPIC_API_KEY` and `ANTHROPIC_AUTH_TOKEN` take precedence over a claude.ai login, so signing in isn't enough while either one is set.

   ```bash
   unset ANTHROPIC_API_KEY
   unset ANTHROPIC_AUTH_TOKEN
   ```

2. **Edit `settings.json`.** Delete `apiKeyHelper` if it is set there, since it also outranks the claude.ai login.

3. **Switch off any Anthropic profile or federation credential** that you use.

4. **Sign in if you are left with no credential.** A fully signed-out session with feature-flag fetching enabled answers `/schedule` with `/schedule requires a claude.ai subscription. Run /login to sign in with your claude.ai account.` Run `/login`. Before v2.1.268, a signed-out session instead showed the Claude for Enterprise message that a Console API key produces.

5. **Submit `/schedule` again.**